The region variable and the region flag behave differently when Anthropic's `ant` CLI decides whether to use Claude Platform on AWS. Passing `--aws-region` chooses the platform, while a shell that exports only `AWS_REGION` doesn't. An AWS API key also makes the choice. For a setup based on environment variables, the piece to add beside `AWS_REGION` is the workspace ID, `ANTHROPIC_AWS_WORKSPACE_ID`; for a flag-based one, `--aws-region` goes with `--aws-workspace-id`. All of this requires version 1.42.0 or later, and a newer release for `ant apply`.